Reproducibility is the reason a simple lookup comes back with its query attached, shown in a code block or collapsed. The answer itself is given directly, with whatever context is relevant. This is how Anthropic's Data Analyst plugin tells Claude to present a quick answer, such as a reply to "How many users signed up last week?", under its `/analyze` skill.